**Where do I pass the token when constructing the client in CI?**

*Federated access to the Anthropic Admin API, `org:admin` rule in place. I can't see which constructor argument takes the credential.*

None does: construct the SDK client with no arguments and set these environment variables instead.

```bash
export ANTHROPIC_FEDERATION_RULE_ID=fdrl_...
export ANTHROPIC_ORGANIZATION_ID=<org-uuid>
export ANTHROPIC_IDENTITY_TOKEN_FILE=/path/to/jwt  # or ANTHROPIC_IDENTITY_TOKEN
export ANTHROPIC_SERVICE_ACCOUNT_ID=svac_...       # optional
```

The rule ID names your `org:admin` federation rule, and the optional service account ID names the rule's target. The SDK or `ant` CLI exchanges the JWT for an access token automatically and refreshes it before it expires. One duty stays with you: by default a JWT with a `jti` claim is accepted once, so write a fresh one to the file before each new process and each refresh.